**Side by side: which credential goes with which Linked billing caller**

A Linked billing integration (beta, Claude API) bills requests to a customer's Claude organization, and its samples authenticate in three ways. The operator service account is the developer's own identity for sending those requests.

| Caller | Credential | Supplied through |
| --- | --- | --- |
| SDK or CLI | The operator service account's federation settings, including a federation JWT | Environment variables, with the JWT's file in `ANTHROPIC_IDENTITY_TOKEN_FILE` |
| cURL to the Claude API | The service account's access token | `ANTHROPIC_AUTH_TOKEN` |
| Requests to `auth.claude.com` | A client assertion | The file named by `CLIENT_ASSERTION_FILE`, or the `YOUR_CLIENT_ASSERTION_JWT` placeholder |

**Rows one and two conflict.** `ANTHROPIC_AUTH_TOKEN` outranks federation, and so does `ANTHROPIC_API_KEY`. An SDK or CLI process that can see either variable uses it ahead of the federation settings. Keep the access token in the environment of the cURL requests only, and clear both variables where SDK or CLI code runs:

```bash
unset ANTHROPIC_AUTH_TOKEN ANTHROPIC_API_KEY
```

**Rows one and three look alike but differ.** Both involve a JWT, yet the two tokens usually need different audiences. Give each its own file.

**Row three has two more rules.** The client assertion is issued by the developer's identity provider, and it has to be a JWT for the app's **Expected audience**. It also rotates, which explains why samples that use `CLIENT_ASSERTION_FILE` open the file again for each request.